A valid token does not protect a Claude API call from a 401 when an old key lingers in the environment. With a token and an API key configured together, the key takes precedence (some older Anthropic SDK majors send both headers), so a stale key fails the call. The two variables involved are `ANTHROPIC_AUTH_TOKEN` and `ANTHROPIC_API_KEY`, and the remedy is to unset whichever one is unintended.